**Hit my plan limit in Claude Code, deadline today. Options besides waiting?**

Two slash commands help here. Run `/usage` first to see your plan limits and when each one resets. Then run `/usage-credits` to get additional usage. What that command does depends on your plan:

* On Pro, Max, and Ultra, you buy the additional usage yourself.
* On Team and Enterprise, you request it from your admin.

If you want higher base limits rather than extra usage on top of your current plan, upgrade the plan. The options are listed at claude.com/pricing. When the message names the Opus or Sonnet limit specifically, you can also run `/model` and switch to a model outside that family.